At a community radio station, tonight's playlist exists only as bytes in a running Python program, while older playlists sit in an archive folder. The volunteer developer needs to send both kinds to Claude Platform and has begun writing separate code for the station's async web server.

The Anthropic Python SDK's `client.files.upload()` covers both cases. For bytes held in memory, pass a `(filename, content, content_type)` tuple. For a file on disk, pass a path.

```python
from pathlib import Path
from anthropic import Anthropic

client = Anthropic()

# In-memory bytes
client.files.upload(file=("file.txt", b"my bytes", "text/plain"))

# From disk
client.files.upload(file=Path("/path/to/file"))
```

The async client, `AsyncAnthropic`, has the exact same interface. When it is given a `PathLike` instance such as `Path`, it reads the file's contents asynchronously by itself, so the server needs no file-reading code of its own for the archived playlists.